**Managed Agents: can Claude run shell commands and change files? Where does that happen?**

Yes to both, and it happens in the sandbox. In Claude Managed Agents (beta), each session runs in an environment, which is either an Anthropic-managed cloud sandbox or a self-hosted sandbox on your own infrastructure. The built-in Bash tool executes shell commands there. A separate group of built-in tools, file operations, works on the sandbox's files and supports five actions: read, write, edit, glob and grep. An agent fixing a bug could grep for a function name, read the matching file, edit it, and then use Bash to run a command that checks the change.